# Briefing: marketplace rules for the commerce-agents reference agents

The commerce-merchant-operations skill, one of the skills in the commerce-builder plugin from Anthropic's anthropics/commerce-agents repository, sets out how the reference agents behave when many sellers share one platform. Four of its rules follow.

**One fence for everyone.** The merchant agent returns every tool result inside a wrapper called the fence, `MERCHANT_FENCE` in `merchant_agent/fencing.py`. In a marketplace, content from many sellers passes through that single fence. No per-seller label exists, and no seller's text escapes it.

**Sellers as a search dimension.** In a shopping deployment, the seller is something to search on, carried in `SearchFilters.attributes`, and the components show it. When the platform's terms and a seller's terms differ, the results of `search_policies` state whose terms they are.

**Scope set by the session.** Provenance, meaning the record of which ids the agent's tools have returned, is kept per session, and caps are per session too. A session can stage changes against the listings that its own tools returned and against no others.

**Messages carry no authority.** Buyer and seller messages reach the model as fenced material. If one of them says that a change is approved, no approval mark is set. With `require_host_approval` at its default of `True`, the mark is an entry in `MerchantSessionState.approved_change_ids`, and only host code writes there.